A university lab built a benchmark harness that compares Claude models year over year. One older model can no longer be called, and the developer maintaining the harness is asked why it went away and whether it is gone for good.

Anthropic currently deprecates and retires models to ensure capacity for new model releases. It acknowledges three downsides: users who value a specific model must migrate, researchers lose access for ongoing and comparative studies, and retirement introduces safety- and model welfare-related risks.

As mitigation, Anthropic has committed to long-term preservation of model weights, among other measures, and hopes at some point to make past models publicly available again. This is a hope and does not restore access: requests to retired models fail, so the harness has to drop that model from live runs. Details appear in "Commitments on Model Deprecation and Preservation" at `https://www.anthropic.com/research/deprecation-commitments`.